Streaming with server-side fallback on the Claude API lets an application do three things with a response. It can display text while the text streams in, it can mark the point at which a different model takes over, and it can find out which model answered. Server-side fallback is the beta feature (header `server-side-fallback-2026-07-01`, request field `fallbacks`) in which the API retries a request on another model after a refusal from a safety classifier.